**Writing a switch statement for unavailable turns in Compliance API local session transcripts. What are the possible reasons?**

When `provenance.type` is `content_unavailable`, the message's `content` array is empty and `provenance.reason` says why. For this Claude Enterprise endpoint the values are:

- `not_captured`: no content is available for the turn.
- `client_aborted`: the client closed the connection or canceled before the response completed (assistant turns only).
- `cmek_key_revoked`: reserved for an unavailable customer-managed key, and not currently returned.
- `retention_elapsed`: the content aged past retention.
- `oversize`: a single message exceeded the per-message size bound. The message is still returned, with empty `content`.

Add a default branch too, since clients should tolerate reasons they don't recognize.